# Two Attributes Named `source` in `anthropic_beta_skill`

The name `source` appears twice in the schema of `anthropic_beta_skill`, the data source in the Anthropic Terraform provider (public beta) that reads a Skill. One is an input filter and the other is a result, and they differ in location, shape and listed values.

| | `find_one_by.source` | top-level `source` |
|---|---|---|
| Direction | Optional input | Read-only result |
| Shape | String | Nested object with a `type` string |
| Purpose | Filters skills by source | Says where the Skill comes from |
| Listed values | `"custom"`, `"anthropic"` | `"custom"`, `"anthropic"`, `"anthropic_example"`, `"plugin"` |

As a filter, `source` is the only attribute inside the optional `find_one_by` argument. The value `"custom"` limits results to skills that users created, while `"anthropic"` limits them to skills that Anthropic created.

As a result, `source` sits beside five other read-only attributes: `id`, `display_name`, `latest_version_id`, and the ISO 8601 timestamp strings `created_at` and `updated_at`, which give the times of creation and of the last update. Its nested `type` string takes one of four values:

- `"custom"` marks a Skill authored by the platform user and private to their workspace.
- `"anthropic"` marks a Skill published by Anthropic, which is shared and read-only.
- `"anthropic_example"` marks a sample Skill that Anthropic publishes.
- `"plugin"` marks a Skill resolved from an installed plugin.

The values `"anthropic_example"` and `"plugin"` are therefore documented as possible origins of a Skill, but they are not among the values listed for the filter.